**Q: I'm new to TRES. I triggered an export, looked the report up by name, and `results` came back empty. I figure it's still being queued, so I should just keep waiting?**

No. According to the tres-report-create skill for TRES Finance, an empty `results` from the lookup by name is a silent failure, not "in progress", and success must not be reported. The skill tells Claude to re-check the trigger: params must be passed as GraphQL variables rather than inline literals, the variables must be named exactly `exportName`, `exportFormat`, `currency`, `outputFormat` and `timestamp_*`, and their types must be correct. Claude then re-triggers once. If there is still no row, it is told to stop and tell the user that the report failed silently and could not be created, rather than loop forever.